Dynamic filtering is a capability of Claude's web search tool in which Claude writes and runs code to keep only relevant results before they reach the context window. It arrived with `web_search_20260209` and works with Claude 4.6 and later models and Claude Mythos Preview. Two platforms lack it: Microsoft Foundry (hosted on Azure) and Claude Models on Google Cloud (Google managed). Each of them provides web search in the Messages API through `web_search_20250305`, the basic version, and no newer one.